**The AWS KMS key policy from CMEK setup**

The key policy created during setup of customer-managed encryption keys (CMEK) on Claude Platform applies to the whole Anthropic organization. Under that policy, every workspace in the organization can use the AWS KMS key. Narrowing this access is optional: a condition added to the key policy names the workspaces that are allowed, and any workspace left off that list is unable to use the key.